**Where to put critical details in a long prompt**

The beginning or the end is where the most critical details belong when a model is given a long context. Position is half of the recommendation, and the other half is that the information should be clearly structured. Anthropic offers this as its strategy for long content in the guide "Best practices for prompt engineering for 2026," which carries the date November 10, 2025.